Claude Startups, Anthropic's program for founders building companies on Claude, gives members a one-time API credit of $1,000. As described on October 6, 2026, the credit becomes available as soon as a company is approved. Anthropic says this lets members get started right away: they can wire up the API, test a few ideas, and run early evals (evaluations).